Tech-enabled sexual abuse (TESA) can be understood from two sides, legislative and support, and William Bondurant said his organization knows both. The legislative view comes from a policy team working on laws like the Take It Down Act. "We know what survivors are up against, and we build survivor-facing tools accordingly," said Bondurant, who is CTO of RAINN, the Rape, Abuse & Incest National Network.